**"Add role" in Claude Enterprise**

"Add role" is the button under Organization settings > Roles that starts a new custom role in a Claude Enterprise organization. After clicking it, the admin names the role and works through four tabs. Capabilities sets which features the role grants, Permissions sets admin permissions, Connectors sets connector permissions, and Models sets model access along with a default model for the role. Clicking "Save" finishes the role. This work needs Owner or Primary Owner access, or a custom role with Identity & Access set to Manage.